Two or three recommended A/B tests accompany a drafted email sequence, drawn from variables such as email length, send time, call-to-action text and subject lines. Naming the variable is not enough: the recommendation also has to cover how to split and how the winner is measured. Claude receives this instruction from the email-sequence skill, which belongs to Anthropic's Marketing plugin in the anthropics/knowledge-work-plugins repository.